**`max_tokens` inside the `advisor_20260301` object is the one that bounds advice**

`max_tokens` on the advisor tool definition limits the advisor model's thinking plus text for each call. The request's top-level `max_tokens` places no bound on that output, which is the advisor's largest cost driver. In Python, for the beta advisor tool in the Claude Messages API:

```python
tools = [
    {
        "type": "advisor_20260301",
        "name": "advisor",
        "model": "claude-opus-5-6",
        "max_tokens": 2048,
    }
]
```

Here each consult of Claude Opus 5.6 is capped at 2048 output tokens. Managed Agents has no `max_tokens` option for its advisor.